Enabling async tools (beta) in a Claude Managed Agents session changes how the agent reaches its tools. Direct calls to built-in, MCP, and custom tools are no longer available to it. The agent writes short scripts that make those calls, and the scripts execute on Anthropic's servers. A call to any of the three kinds of tool can be in progress while the agent moves on to something else.